To end one specific session on a self-hosted Claude Managed Agents worker (beta), send a stop request for its work item, identified by work ID and environment ID. The request asks the worker running the session to shut it down. With a Python `anthropic.Anthropic()` client, and both IDs held in variables, the call looks like this:

```python
work = client.beta.environments.work.stop(work_id, environment_id=environment_id)
print(work.state)
```

Terminal users run `ant beta:environments:work stop`, and the underlying endpoint is `POST /v1/environments/{environment_id}/work/{work_id}/stop`.